**I usually have two Claude Code sessions open, one on the backend and one on the frontend. I assume they can't talk, so I copy notes between them by hand. Is there a better way?**

That assumption doesn't hold for Claude Code. Its cross-session messaging feature lets Claude send messages to your other sessions. Claude can pass a message from one of your sessions to another, so the backend session can relay something to the frontend session.

Cross-session messaging serves a different purpose from subagents. A subagent is spawned on demand for a task, works in an isolated context and returns a summary. Cross-session messaging connects sessions that are your own. Setup instructions, examples and configuration options are in the cross-session messaging guide.